**How does my actual request get into the artwork when Claude uses the canvas-design skill?**

Through a step that Anthropic's canvas-design skill titles "DEDUCING THE SUBTLE REFERENCE" and marks as critical. It comes after the design philosophy is written and before the canvas is created. Claude is told to look at your original request and identify the subtle conceptual thread in it. That topic is then embedded within the art itself as a niche reference, which the skill describes as "not always literal, always sophisticated." Your subject may therefore appear indirectly in the piece instead of as a plain depiction.